Long sessions in a warehouse stock-audit agent on Claude Sonnet 5.6 fill up with old content. The developer's own trimming code deletes early turns, and requests then fail with 400 errors. She hesitates to let the Claude API shrink the context, expecting the same result.

Her trimming fails the prefix check because it changes messages she sends ahead of existing thinking blocks. The check compares what was sent, not what Claude read. Context editing and compaction at a token threshold change only what Claude reads, so they never count as a change and never fail the check.

On-demand compaction is a different case. It has its own conditions for kept thinking to stay valid, so the guarantee for threshold compaction doesn't carry over to it. If she keeps trimming in her own code, she can instead remove the thinking from the turns she keeps.